A QA analyst named Hana attaches a spreadsheet of failing test cases to a session from the Claude mobile app. Claude can't find it, and later can't hand her a report file either.

Her session runs in a Claude Code self-hosted environment, a public beta for Team and Enterprise plans where the company's own runner executes cloud sessions. That runner sends model requests to Google Cloud's Agent Platform. In self-hosted sessions on Agent Platform or Amazon Bedrock, file exchange is cut off in both directions. Files that developers attach in claude.ai, the mobile app or the desktop app don't reach the session, and Claude can't send files back with the `SendUserFile` tool.

To get the spreadsheet in front of Claude, Hana puts it in the repository the session works on. Placing input files on the runner is the other option.